Subtitle editors at a film-localization studio want Claude to work hard on wordplay and go light on timing tweaks within the same chat. Before committing, the engineering lead asks whether any cloud offers this as a finished feature, and whether any model will do.

The feature is per-message effort: a `system` message with empty `content` and a new level in `output_config.effort`. Every platform that lists it offers it through the Messages API with beta status: the Claude API, Claude Models on Google Cloud, Microsoft Foundry, Amazon Bedrock, Amazon Bedrock (`bedrock-runtime`) and Claude Platform on AWS. Managed Agents does not have it.

Only select models qualify, and the lists differ by platform and hosting option. Claude Opus 5.6, for example, is listed on Microsoft Foundry (hosted on Anthropic) but not on Microsoft Foundry (hosted on Azure). An unsupported model, such as Claude Fable 5, returns a 400 error.